A catch-up pass and then an ongoing pass: that is how session coverage works on a self-hosted Claude Managed Agents server. At the start, sessions going back 28 days are reviewed. Afterward, once a day, the review picks up whatever sessions appeared or changed since the previous run. Risk detection calls the opening pass the first check and the repeating pass the daily check.